**A user attached a long document, but the transcript my server received looks incomplete. Is my parser dropping data?**

Possibly not. With Inference hooks in Claude Enterprise, the transcript sent to your AI security server might hold only the parts of a document that Claude reads as text. A prompt frame, the request body your server gets for a prompt check, can carry an attachment's metadata and its extracted text. It never carries raw file bytes or raw image bytes, so you can't rebuild the original from it.

The whole file is available only through a different path: file checks (beta), which cover some claude.ai uploads and include the file only if an Owner turns on **Send file content**.